Frontier problems are the case that justifies the most expensive token setting on Claude Opus 4.7. Elsewhere the extra cost is usually significant and the improvement relatively small, and some structured-output jobs or less intelligence-sensitive tasks can end up overthought. That setting is `max` effort, chosen through `output_config.effort` in the Messages API. Both it and `xhigh` need a generous output limit for thinking and acting across tool calls and subagents: try 64k tokens for `max_tokens`, then adjust.